Months ago, Deshawn wrote a nightly script that runs Claude Code without an interactive session, and he pinned a model in it. He also named models in the header blocks of a few agent definitions. How would he find out if one of those models were being retired or swapped for a newer one?

Claude Code 2.1.183 added a warning that appears when the requested model is deprecated or has been automatically updated to a newer model. In print mode, which is the mode started with the `-p` flag, the warning is shown on stderr. Deshawn's script therefore needs to keep or log stderr if he wants to read the message the next morning. The warning also covers models set in agent frontmatter, so the models he named at the top of his agent definitions are included along with the one his script requests.